**Saving context when many MCP tools are configured in Claude Code**

Loading every MCP tool description upfront uses context, especially for someone with many tools configured. From January 14, 2026, Claude Code 2.1.7 stopped doing so once those descriptions went past 10% of the context window: it deferred them and relied on the MCPSearch tool to discover them. Anyone who preferred to turn this off could put `MCPSearch` in the `disallowedTools` setting. The behavior, switched on by default for all users in that release, was MCP tool search auto mode.